Customers of a spreadsheet-formula helper upload files from anywhere, and a teammate asks its developer whether switching off the sandboxes' internet ends all worry about leaks.

It narrows the paths without removing them. In self-hosted Claude Managed Agents on Kubernetes, `egress.mode: closed` leaves a sandbox able to reach your servers and the dispatcher, the component that gives each session its pod. Code that brings its own key or token for your server can store data there.

Three tasks come before agents do real work:

- Ping one unused sandbox pod from another and confirm `100% packet loss`, because some network plugins let pings bypass policies.
- Exclude pods labeled `anthropic.com/role: sandbox` from any network policy that gives all pods cluster DNS.
- Read the mode's other limits in the documentation that ships in the release's archive.